**I rewrote my subagent tool description and kept it short, as I usually do. Claude Fable 5.2 still over-delegates. Now what?**

Go longer on cost. In Anthropic's testing at `high` effort, a longer description focused on what a subagent costs roughly halved the number of subagents Claude Fable 5.2 started, compared with a shorter version.

Confirm that the description does three jobs:

- It states what a subagent adds to the cost of a session.
- It says when delegation is worth it and when it isn't.
- It tells the model how to brief a subagent that it starts.

Then expand on the cost in your particular harness and test the change. Ship the new description in new conversations only, because changing `tools` in a resumed conversation can trigger a 400 error from the prefix check.